A person who needs new slides that match a company's or client's template should load that template first and only then make the request. A prompt such as "Create a market sizing section, 3 slides covering TAM, SAM, SOM with supporting visuals" then produces slides whose layouts, fonts, and colors come from the slide master and that follow the template's formatting rules. This is the build-from-templates feature of Claude for PowerPoint, Anthropic's PowerPoint add-in, generally available on Pro, Max, Team, and Enterprise plans.